**Q: Where do I tell Claude Desktop about our identity provider for Google Workforce Identity, and which fields are mandatory?**

Use `inferenceVertexWorkforceOidc`, an object key available since version 1.10628.0 in Claude Desktop on 3P (third-party inference) with Google Cloud's Agent Platform, formerly Vertex AI. It describes your organization's OpenID Connect (OIDC) identity provider. Users sign in there, and the app exchanges their ID token at GCP STS.

The only attribute marked required is `clientId`, the OAuth client ID of the desktop app registration at your identity provider. That registration is a public client that uses PKCE. The app also needs to locate the provider, so set `issuer`, or set `authorizationUrl` and `tokenUrl` instead. The space-separated `scopes` attribute defaults to `openid profile email offline_access`.